Mid-conversation system messages and tool changes are a Claude API feature area with these identifiers: messages with `role: "system"`, `clear_at`, and the pair `tool_addition` / `tool_removal`. It matters for preserved thinking on models such as Claude Fable 5.2, where each `thinking` block's `signature` records the top-level `system` prompt and the set of `tools`. Re-rendering that prompt or growing that tool list between requests counts as an edit, which loses later reasoning or fails the request.